**Should my Inference hooks server remember past verdicts and go easier on re-uploads of a file that's already stored?**

Keep it stateless. With file checks (beta, Claude Enterprise only), Anthropic sends your AI security server a file frame for each covered upload, and each verdict should rest only on what that frame holds. That way the same file gets the same answer every time it appears.

The frame also gives you no way to recognize a replacement. When an upload replaces a stored file, `file_name` is the name of the stored file, while the other `file` fields, such as `media_type`, `size_bytes`, `sensitivity_labels`, and `content`, describe the incoming file. A familiar name can therefore sit on entirely new content, and nothing marks the frame as a replacement or a first upload.